Filter query parsing, as described in the Canopy build plan from Anthropic's archived riv2025-long-horizon-coding-agent-demo repository, happens in three steps. The query string is first split into tokens, the tokens are parsed into an abstract syntax tree (AST), and the AST is evaluated against issue objects. The parser has to handle field comparisons, AND/OR/NOT and parentheses, as well as relative dates such as `-7d` and `today` and absolute dates. For the implementation, the plan suggests considering a parsing library or writing a simple recursive descent parser.